The Revolut X plugin for Claude, made by Revolut LTD., includes six tools for setup and authentication. In the order that the Claude marketplace lists them, they are `get_instructions`, `get_trading_setup`, `generate_keypair`, `configure_api_key`, `get_cli_install_command` and `check_auth_status`. They sit alongside the plugin's other tools for balances, orders, market data and backtesting.